**Q: We route Claude Desktop traffic to Claude Platform on AWS through our own proxy, and some turns in the Claude tab are failing in Manual mode. Could the proxy be the cause?**

It could. In Claude Desktop 19.39161.1 or later, Claude-tab sessions in **Manual** mode ask the inference provider to review Claude's shell commands and the sub-agents that it starts. If your proxy refuses the requests that ask for this review, turns in the Claude tab can fail.

The fix belongs on the proxy: configure it to pass each request through unchanged. You can't avoid the problem from the app, because no Claude Desktop setting turns the review off, and it applies even where `autoModeEnabled` is `false`.